**Q: Claude refused to overwrite a labeled Word document in SharePoint, but we never configured any label blocking. Isn't that list required for this to happen?**

No, this refusal doesn't depend on a list. The local Microsoft 365 connector in Claude Desktop won't overwrite a Word, Excel, PowerPoint, PDF, or MP4 file that Microsoft reports as labeled, whether or not a `sensitivityLabels` list is configured. The reason is that replacing the file's content could remove its Microsoft Purview sensitivity label. The optional list is a separate control, which keeps Claude from reading or changing content that carries the labels you name.